# Checklist: before marking a session transcript unrecoverable

Work through these checks when a transcript read from the Claude Compliance API ends in a 404 `not_found_error`. Local sessions ran on users' machines; remote sessions ran in the cloud.

- [ ] **Did the whole local API fail, or one ID?** When every local session call, the list among them, answers `Local sessions are not available.`, stop here. Hold on to the queued IDs, retry at the next scheduled run, and take a persistent failure to your Anthropic representative together with the `request-id` response header.

- [ ] **Has the remote session started?** Query `GET /v1/compliance/apps/sessions/remote` and read the session's `status`. A `pending` session has produced no transcript so far, and `GET /v1/compliance/apps/sessions/remote/{session_id}/messages` replies `Remote session not found.` until it starts. Try again once the status has moved on from `pending`.

- [ ] **Is the remote session still listed?** The identical message is returned for a `cse_...` ID that does not exist or has been deleted. A session that no longer appears in the remote list was deleted, and its transcript cannot be fetched.

- [ ] **Is the local session still listed?** Compare the ID with `GET /v1/compliance/apps/sessions/local`. A session that has left the list either aged past retention or is no longer in an organization your key can read. Its transcript is not retrievable, so remove the ID from the queue.

- [ ] **Could zero data retention apply?** With zero data retention in effect for a local session, the detail and messages endpoints both return `Local session not found.` A session that never existed gets that very message, so avoid recording "bad ID" as the cause on the strength of the text alone.